**Q: When students use AI, I see the final essay but have no idea what choices they made along the way. How do I get a look at that?**

Use a process-based assignment. In Claude Academy's Teaching AI Fluency course, the lesson "Designing assignments for AI Fluency" describes this type as making invisible decision-making visible through documentation. It offers two examples. One is the annotated chat log, where the student's conversation with the AI comes with their notes on it. The other is the recorded narration. Pair either with the lesson's principle of pedagogical transparency, which means being clear with students that their collaboration process is assessed and not only the essay they produce.